**Showing shoppers the steps without the reasoning**

An online store's support bot looks up orders and shipments with Claude Opus 5.6. Its developer wants customers to see lines like "Found your order, checking the carrier." He tried `display: "summarized"`, but nothing distinguished the customer-friendly notes from summarized reasoning.

Progress updates on the Claude API solve this: an application shows the short notes Claude writes between tool calls while the reasoning stays hidden. He switches to `display: "updates"` and sends the `thinking-display-updates-2026-08-18` beta, which this value requires. Every `thinking` block with text is then an update and can be displayed.

Each update is a separate block with its own signature. It sits after any reasoning block and directly ahead of the `tool_use` or `server_tool_use` block it introduces. Empty blocks should render nothing. On Claude Opus 5.6, notes longer than a sentence or two become updates, while shorter remarks remain `text` blocks.